`project/team-chat-api/.env` and `project/chatbot-api/.env` are the mode-specific environment files named in the Team Chat preflight runbook of the Zoom plugin (anthropics/knowledge-work-plugins). They matter when credentials are split by mode, in which case the runbook tells developers to verify that the server loads these actual files at runtime. It also cautions against assuming that the root `.env` is enough.